**Option A of scArches model surgery: `load_query_data`**

Option A is the recommended surgery approach in the scArches (single-cell architecture surgery) guide of the scvi-tools skill in Anthropic's bio-research plugin. It first calls `prepare_query_anndata`, which aligns the query data structure to the reference. It then calls `load_query_data` to build an extended model initialized from the reference weights, and trains that model with `max_epochs=200`.

```python
scvi.model.SCVI.prepare_query_anndata(adata_query, reference_model)
extended_model = scvi.model.SCVI.load_query_data(adata_query, reference_model)
extended_model.train(max_epochs=200)
```

Here `adata_query` is the new data and `reference_model` is the loaded scVI reference.